A developer guessing at how to collect finished Message Batch output with the Claude API PHP SDK might try a method named `results()`. That guess fails, because the PHP SDK has no such method. Batch results come from a single method whose name carries a `Stream` suffix: `resultsStream()`, called on `$client->messages->batches` with the ID of the batch.

```php
// Not available in the PHP SDK:
// $client->messages->batches->results($batch->id);

// The only results method:
$results = $client->messages->batches->resultsStream($batch->id);
```